**Q: I'm new to MCP and writing my own client. Is there any guidance on what I should use to check tool schemas?**

Yes. SEP-1613, the Model Context Protocol (MCP) proposal created 2025-10-06 with status Final, recommends that implementations use well-maintained JSON Schema validator libraries and keep them updated, as you would with any dependency. The advice appears among the proposal's security considerations.

When choosing a library, note what the same proposal asks of clients: they must support at least JSON Schema 2020-12, and must validate each schema according to the dialect it declares in `$schema`, or 2020-12 when it declares none. SEP-1613 is preserved as a historical record, so confirm present-day requirements against the current MCP specification and its changelog.